`status=["pending"]` restricts `increase_requests.list` to the Claude Enterprise spend limit increase requests still waiting for a decision, which makes it the first call of a scheduled review job. In the Python SDK:

```python
client = anthropic.Anthropic()

increase_requests = client.beta.organization.spend_limits.increase_requests.list(
    status=["pending"], limit=100
)
```

Each returned request names the requester in `actor.user_id` and includes a live `spend_summary` holding their current effective `amount` and `period_to_date_spend`. The job can decide on a request from those fields, with no further lookup.